A travel-booking agent's backend sent a token renewal, and the connection dropped before the answer came. The new tokens may exist, but the developer never received them. Can she try again?

Once, and quickly. In Linked billing (Claude Platform OAuth beta), a replaced refresh token can recover a lost answer only on its first repeat within 30 seconds, and a later arrival ends the customer's connection. Anthropic's Python refresh sample resends the same request one time under a tighter limit:

```python
SECOND_REQUEST_DEADLINE_SECONDS = 4

if lost:
    if time.monotonic() - started > SECOND_REQUEST_DEADLINE_SECONDS:
        raise hold_error(connection_id, "A refresh got no usable answer.")
    ...  # one more httpx2.post with the same request
```

`started` is the time of the first send, and `hold_error` builds a `RefreshOnHoldError`. Keep the deadline under the 10-second read timeout so that a timed-out request is never resent. If the deadline passed, or the second request gets no answer or a status other than `200`, the error is raised and the record stays on hold.